**Cost figures rose after an update**

Elias built a mod for Claude Code that makes its own model calls with `$.model.complete` and `$.model.classify` to summarize and sort incoming tickets. He had been tallying those calls in a spreadsheet to add to his session totals. After updating, the reported session cost was higher for the same work.

Claude Code 2.1.325 (November 13, 2026) changed cost accounting to count a mod's `$.model.complete` and `$.model.classify` calls. The change covered four places:

- `/cost`
- `$.session.usage()`
- `--max-budget-usd`
- the cost and token metrics

Elias can drop the spreadsheet, since adding it on top would count those calls twice. He should also review any `--max-budget-usd` limit he passes, because the mod's calls now count toward it.